**How can an agent in Claude Managed Agents work with my GitHub repo? Do I pick between cloning it and using an MCP server?**

You don't have to pick, because the two mechanisms complement each other. Claude Managed Agents (beta) lets you mount a GitHub repository into the session sandbox, which puts a clone of the code on the agent's filesystem. You do this with a `github_repository` entry in the session's `resources` list. Separately, the agent can connect to the GitHub MCP server, which is the route for making pull requests; that server is declared on the agent definition. A code review agent that reads a project and then opens a pull request would use both: the mount for the files, the MCP connection for the PR.